**How to find and fix colliding file paths in a plugin**

A content scan in the Claude Platform Plugins API can end with `status` set to `errored` and `reason` set to `scan_invalid_archive` (with hyphens in place of underscores when the request sends the `ce-plugins-2026-09-01` beta). The scan refused or could not process the archive, so scanning it again does not help. The files must change, and the result must be stored as a new version.

**1. Look for path collisions.** Two paths collide when they differ only in letter case, Unicode normalization, or trailing dots and spaces. A plugin synchronized from Git can contain such a pair:

```text
Read.md
read.md
```

Rename one of the two files.

**2. Look for very repetitive content.** This is another known cause of the same `reason`, and other causes are possible.

**3. Store the fix where the plugin's versions come from.**

- *Marketplace synchronized from Git:* make the rename in the repository. The next synchronization stores the new version. To avoid waiting, ask someone who manages the marketplace to start a synchronization in claude.ai, since the Plugins API cannot start one.
- *Organization-owned plugin, `manual` marketplace:* upload a version through the API. Check the pin first, because members can lose a plugin that is not pinned to a served version.
- *Member-owned plugin, `manual` marketplace:* send the fix to the owner, who stores the version in claude.ai. The API cannot upload to this plugin.

**4. Read the new version's `content_scan`** and act on the result that it shows.